# Decision guide: an expired Anthropic credential profile in Claude Code

An Anthropic credential profile holds a saved login credential that Claude Code can authenticate with. When that credential has expired and the profile contains no refresh credential that Claude Code can use, Claude Code stops every request locally, with no retry, and shows one of these:

```text
Anthropic profile login expired · Re-authenticate your Anthropic profile
Login expired · Run /login to sign in again, or re-authenticate your Anthropic profile
```

**Start with the first words.** `Anthropic profile login expired` means you chose the profile with the `ANTHROPIC_PROFILE` environment variable. `Login expired` means Claude Code discovered the profile in your configuration directory and its auth mode is `user_oauth`. In that second case run `/login`: a working `/login` outranks the discovered profile, and Claude Code then authenticates with your claude.ai account.

**To renew the profile, ask what created it.**

| Origin | Action |
| :- | :- |
| Keyless Console sign-in, or the Claude Platform CLI's `ant auth login` | On a machine that offers the keyless sign-in, run `/login`, choose the Anthropic Console account, then **Sign in with your Console account**. Claude Code replaces the expired credential in the profile. |
| Another tool | Sign in again with that tool. **Sign in with your Console account** would leave the profile untouched and create an API key. |
| An administrator provisioned the credential | Ask them to issue a new one. |

Where your organization has turned off sign-ins without an API key, switch to an API key instead.

**To leave the profile behind,** unset `ANTHROPIC_PROFILE` if you set it and authenticate differently, for example with `/login` or `ANTHROPIC_API_KEY`. The `/status` command confirms the active credential source and the profile name.